**MCP Python SDK and JSON Schema 2020-12**

The Model Context Protocol (MCP) Python SDK was listed as already compatible in SEP-1613, the proposal created 2025-10-06 (status Final) that made JSON Schema 2020-12 the default dialect for schemas embedded in MCP messages. The SDK uses Pydantic for schema generation, and Pydantic defaults to 2020-12 through `.model_json_schema()`. SEP-1613 is kept as a historical record of the accepted design, so later protocol changes appear in the current MCP specification and its changelog rather than in the proposal.